**Field ownership in the quality register record**

The quality register record contract in Anthropic's claude-for-manufacturing plugin assigns each field to the skill that knows it at that moment. When `ncr-writeup` writes the NCR (nonconformance report), the NCR fields and the status are known, so it writes them. When `root-cause-capa` drafts the 8D investigation, the investigation fields are known, so it writes those. A skill never fills in a field it does not know yet. It leaves the value null, and the page says *not yet*.